Users of a spreadsheet cleanup agent complain that it seems frozen. The agent, built on the Claude API, makes tool call after tool call, and the chat window shows no words in between. The developer considers adding canned messages such as "Still working" to cover the silence.

Claude Platform has a feature for this: progress updates, the notes that Claude writes between tool calls. On the models that write them, these notes come back as thinking blocks, and those blocks are empty by default. An interface that renders only `text` blocks displays nothing for them, and one that prints the empty thinking blocks shows nothing either.

The fix is to show progress updates in the agent's interface, so that users can read Claude's own notes between calls. This applies only to models that write such updates, so the developer should confirm that the agent's model is one of them.